**Q: Once the self-hosted Agent Proxy for Claude Code is running, can sessions still go around it?**

They can, unless you put network rules in place. Anthropic warns that without network rules limiting your self-hosted runners to the proxy, Claude Code sessions can connect to other hosts directly. Running the self-hosted Agent Proxy for Claude Code is therefore not enough to confine sessions to it, and the restriction comes from rules that limit the runners to the proxy. The proxy itself, announced in beta on December 18, 2026, is a Linux program in your network that checks each request with Anthropic's servers and adds your credentials to the allowed ones.